**Worked example: a 404 from the Compliance API's Security posture endpoint**

Priya maintains a job that calls the Security posture endpoint of the Compliance API. One morning the calls start returning 404 for her organization.

Her first guess is that her own permissions in claude.ai have changed. She has a custom role with **Can manage** set in the **Security posture** row of its **Admin permissions** tab. That guess can be ruled out, because no member's access to the Security posture page is checked when the Compliance API responds to a call.

Next she opens **Organization settings** in claude.ai and selects **Security posture** (https://claude.ai/admin-settings/security-center), which brings up the page headed **Security Center**. It shows no results, only the words **Security Center is off**. Someone has used **Turn off Security Center**, found in the actions menu at the end of the header row. This explains the error: while the page is off, the endpoint answers 404 for the organization.

Priya cannot fix it herself. Her only access comes from the **Security posture** row, so she has no **Turn on** button, and a notice tells her to ask an organization owner.

The Owner is away, so she contacts Marco, whose custom role has **Owner access**. The notice mentions an organization owner, but a Primary owner or a member with Owner access can turn the page on as well. Marco sees the same **Security Center is off** message, with a **Turn on** button as well. He selects it, which ends the condition that was producing the 404.